The Railway plugin for Claude Code contains five reference modules. The first covers project and service setup. Code deployment, with build log streaming, is the second. The third handles environment and variable configuration, including template syntax. A fourth deals with operational monitoring through metrics and log queries, and the fifth gives direct access to Railway's API and documentation.